**Q: Where does Claude Code's fast mode actually work? Our org has a mix of Team seats, API keys, AWS and Google Cloud.**

Availability splits across your setups:

- **Claude subscription:** available. On Team and Enterprise plans it is Owner-enabled, so your Team seats depend on an Owner turning it on.
- **Anthropic Console:** available, but Opus 5 needs provisioning.
- **Google Cloud (Anthropic managed) and Google Cloud (Google managed):** available with conditions on both.
- **Amazon Bedrock:** unavailable.
- **Claude Platform on AWS:** unavailable.
- **Microsoft Foundry:** unavailable.

Both AWS routes lack fast mode, so moving from Bedrock to Claude Platform on AWS doesn't add it. For your Google Cloud users, check the conditions for their offering before counting on it.